**Q:** On our Windows machines the `LOCALAPPDATA` environment variable points to a different location than usual. If `sshClientPath` starts with `%LOCALAPPDATA%\`, Claude Desktop follows the variable and finds ssh.exe there, correct?

**A:** Not correct. For a per-user OpenSSH client, Claude Desktop on Windows looks in `AppData\Local` under the user's profile folder, even if `LOCALAPPDATA` points elsewhere. With a value such as `%LOCALAPPDATA%\Programs\Git\usr\bin\ssh.exe`, the client has to be under the profile's own `AppData\Local`. Links don't get around this: with every link and junction followed, the path must resolve to a file in `AppData\Local` under the signed-in user's profile folder. Per-user clients for SSH remote sessions need Claude Desktop 4.4212.0 or later, and should be used only on devices with one user.